An iPhone developer, Callum, wants sign-in pages to appear seamlessly inside his assistant app, so he reaches for the embedded web view that he already uses for help articles.

His app is a Model Context Protocol (MCP) client, and those pages come from URL mode elicitation, which servers use for sensitive interactions that must not pass through the client. MCP version 2026-07-28 requires that a client MUST open the server's URL in a secure manner that doesn't enable the client or the LLM to inspect the page content or the user's inputs.

On iOS, SFSafariViewController is suitable for this and WkWebView is not, so Callum presents these URLs with SFSafariViewController. The iOS pair is only an example, and the same requirement applies to any client implementing URL mode. Callum still has to show the full URL and get explicit consent before opening it.